At startup, a car-wash chain's Java review-reply service fetches its configuration from an internal settings server, and the Claude API key arrives as a string in memory. It never appears as an environment variable. This is the case the Anthropic Java SDK's explicit key option is for: a specific key must be injected into the client.

```java
import com.anthropic.client.AnthropicClient;
import com.anthropic.client.okhttp.AnthropicOkHttpClient;

AnthropicClient client = AnthropicOkHttpClient.builder()
    .apiKey("your-api-key")
    .build();
```

Here `"your-api-key"` is a placeholder: pass the variable holding the fetched key, and do not hardcode a real key. When no particular key has to be injected, `AnthropicOkHttpClient.fromEnv()` is preferred. It resolves credentials from `ANTHROPIC_API_KEY`, or `ANTHROPIC_AUTH_TOKEN`, or an `ant auth login` profile.